**Q: I'd rather not host any infrastructure. Do I need a collector to see what happened in Claude Code and Cowork sessions?**

Not if you use the Compliance API. It returns retained per-session transcripts from Anthropic when you ask for them, and it works with the Compliance Access Key you already have. These session endpoints serve Claude Enterprise data only.

A collector belongs to the other approach. Cowork's OpenTelemetry logging and Claude Code monitoring stream per-event telemetry to a collector that you run, as the activity occurs. That stream includes token, cost, and host metadata. So the choice turns on what you want to see: live per-event telemetry needs your own collector, while transcripts retrieved on request come from the Compliance API.